Automatic controls hold a blind spot for the Compliance API's daily Security posture check, which compares stored Activity Feed activities with the endpoint's current results. If the response leaves out an attestation on an automatic control and your store is missing the activity for it, the check cannot find the gap. The response carries either no sign of that attestation or just the `status` `failed`, and that value looks like the status the automatic check itself gives.